**The earlier operator service account after it is replaced**

The earlier operator service account, meaning the one a Linked billing app used to bill customers before another was selected, loses that ability shortly after the change. Customer access tokens that the back end already holds stop billing at that point too. The back end therefore has to authenticate as the new operator service account, and that account must be a member of the app's default workspace, where requests with customers' own access tokens run. Linked billing is a beta feature of Claude Platform OAuth.